Credential webhooks for vaults in Claude Managed Agents (beta) come in four types: `vault_credential.created`, `vault_credential.archived`, `vault_credential.deleted` and `vault_credential.refresh_failed`. The archived and deleted types have two causes each. They fire when you act on the credential directly, and they fire for every underlying credential when the vault itself is archived (`vault.archived`) or deleted (`vault.deleted`). After a deletion event no object remains to fetch.